The Claude changelog entry on model entitlements, dated July 1, 2026, included an illustration of a role's model access table. In that example, Opus 4.8 was capped at Medium effort, and the effort menu for Sonnet 5 was open on High. Model entitlements are the beta feature that lets admins on Enterprise plans control which models and effort levels are available to specific roles or to the whole organization.